**What a `relay authenticated` line records**

A `relay authenticated` line records that Anthropic accepted the connect token of an MCP tunnel in Claude Enterprise. It is written to the log of the tunnel client, the part of the tunnel stack that connects to Anthropic with that token. After you route the stack's outbound connections through your network's HTTP forward proxy, you search the tunnel client's log for this text to verify the tunnel. The line confirms acceptance of the token only: a tunnel client that bypasses the forward proxy and connects directly to Anthropic logs it too.